An interface can look generated, or it can look as if a person made it for one particular product. Producing the second kind is the purpose claimed by a plugin in the Claude plugin marketplace called Human Design. Anyone looking for it will find the listing at claude.com/marketplace/plugins/human-design, where the description opens with that contrast between human-looking and generated work.